**Code review: proposed MCP tool names checked against SEP-986**

A pull request adds five tools to a Model Context Protocol (MCP) implementation. The reviewer checks the names against SEP-986, the Final-status proposal created on 2025-07-16 that defined a format for MCP tool names.

```text
getUser
DATA_EXPORT_v2
get user
export,csv
report:daily
```

**`getUser` and `DATA_EXPORT_v2`: approved.** Both appear among the valid examples in SEP-986, along with `user-profile/update` and `admin.tools.list`. Uppercase letters are permitted. Names are case-sensitive, so `getUser` and `getuser` are different names, and callers need the exact casing.

**`get user`: change requested.** Tool names SHOULD NOT contain spaces. The proposal restricts spaces and commas to avoid parsing issues and ambiguity. Either `get_user` or `get-user` stays within the format.

**`export,csv`: change requested.** The comma falls under the same rule. A dot or a slash can separate the parts instead, as in `export.csv` or `export/csv`.

**`report:daily`: change requested.** The colon is not an allowed character. SEP-986 allows ASCII letters in both cases (A-Z, a-z), digits (0-9), underscore (`_`), dash (`-`), dot (`.`) and forward slash (`/`), and names SHOULD NOT contain other special characters.

**Length: no issues.** Names SHOULD be 1 to 64 characters long, inclusive, and all five fit. The proposal picked that limit as generous enough for most use cases while preventing abuse.

One caution before merging: SEP-986 is a historical record that omits later protocol changes, so these rules need confirming against the current MCP specification and its changelog.